**Design Note: Scope and Responsibilities When Using Claude Through a Vendor**

This note covers planning for a company that uses Claude in a software vendor's product and applies from the vendor's link. Approval can give its requests a data retention exemption, Enterprise Frontier Safeguards (EFS, in beta), or both.

**Use is limited to the company itself.** Through the vendor, approval covers internal use only, and the applicant confirms this in the application. Offering EFS to customers takes Anthropic's approval for that purpose. Without it, EFS stays internal.

**The application asks where else Claude runs.** Cloud admins supply the IDs of other Claude organizations, AWS accounts, Azure subscriptions, and Google Cloud projects that use Claude, with Google Cloud projects identified by project number. The product team reports whether outsiders use a product that the company built on Claude and whether they can prompt the model. It also provides the product's link and a brief description.

**The exemption depends on the vendor.** Two conditions must hold: the vendor has Legacy zero data retention (Legacy ZDR), and the vendor has finished its own steps with Anthropic. Requests under the Cyber Verification Program are outside the exemption in any case.

**EFS operations stay with the customer.** The bucket and the key are held by the customer, with the vendor assisting in setting them up. The customer's own team reviews every Safety Case, so the plan should assign people to that work.

**Enterprise Data Controls is out of scope.** It doesn't cover requests that go through a vendor.